**Access refused or repository missing: telling the two apart**

When a Claude Managed Agents session (beta, Claude API) cannot get a repository, the `error.type` on the `session.error` event reflects what the repository host said. A host that reports the repository as not found produces `repository_not_found_error`. A refusal of access by the host is recorded as `repository_forbidden_error` instead. Either event can be read from the List Events endpoint, `GET /v1/sessions/{session_id}/events`.